A developer writing a chat notification for permission changes on externally shared Claude artifacts got the direction backwards in his first draft, announcing upgrades that were really downgrades. The data comes from `claude_artifact_invite_role_updated` activities in the Compliance API feed (`GET /v1/compliance/activities`), which record a member changing the access level of an invitation to someone outside the organization.

On these activities, `role` holds the level after the change and `previous_role` holds the level before it. An activity with `previous_role` set to `commenter` and `role` set to `reader` therefore reads "from commenter to reader". `previous_role` is optional and may be null, so the message needs a fallback. His code must also tolerate a missing `invitee_user_id`: that field names the outside account that had accepted the invitation, and it is absent while the invitation is still pending.